The teardown that follows cancellation of a self-hosted Claude Managed Agents (beta) worker mid-session does three things before the process exits. It shuts the session down, uploads new and changed files to any attached memory stores, and removes the store directories. Deletions are not part of it. A memory that the agent deleted therefore stays in the store, except when an earlier sync had already deleted it there.